**Worked example: a doctor's appointment 177 days out**

The Claude Academy course on Claude with Google Cloud's Vertex AI tests its Python reminder assistant with a request that no single tool can satisfy:

> Set a reminder for my doctors appointment. Its 177 days after Jan 1st, 2050.

Fulfilling it means calculating a date and then setting a reminder for that date. The conversation history from the course's run shows the order of events.

**First assistant message.** Claude replied with two blocks in the same message. A text block explained what it needed to do, and a tool use block, which is a request for the application to run a tool, asked for `add_duration_to_datetime`.

**First tool result.** The `add_duration_to_datetime` function works with seconds, minutes, hours, days, weeks and months, and it hands back a formatted datetime string. For 177 days after January 1st, 2050, the string was "Monday, June 27, 2050 12:00:00 AM".

**Second assistant message.** With the date in hand, Claude continued with another message that again held text and a tool use block, this time calling `set_reminder` for June 27, 2050. This is tool chaining: the result of one call fed the input of the next.

**Visible output.** The notebook printed:

```
Setting the following reminder for 2050-06-27T00:00:00: Doctor's appointment
```

That line is all that `set_reminder` produced. In this example the function is a placeholder that prints the timestamp and the content as confirmation, so no system reminder was created for the appointment.